**Which parts of my plugin get used, and which are breaking?**

*My plugin bundles several skills, a hook, and two MCP servers. One user says it's slow, another says it won't load in Claude Code. I assumed the directory only reports install counts.*

It reports more than installs. On a published plugin's page in the Claude directory developer portal, the **Usage** tab has two groups that fit your situation. **Components** shows how often each skill, command, agent, hook, and MCP server is used. **Quality** lists load errors by Claude Code version, which helps with the loading complaint, and gives tool calls, error rate, and latency for each MCP server, so you can compare your two servers when chasing the slowness report.